Mariam is adding live tutoring to a language school's website with the Zoom Video SDK for Web. Teachers can already show their slides, but students see nothing, and she wants to know how the viewing side works.

The screen share guide in the Zoom plugin (anthropics/knowledge-work-plugins repository) describes two ways to receive a share. The canvas-based method, marked legacy, renders into a canvas with `startShareView`. The other uses `attachShareView`, which returns a VideoPlayer element to append to the page; it is recommended and needs SDK 2.2.10+. Both run when the `active-share-change` event reports that someone started sharing.

```javascript
client.on('active-share-change', async (payload) => {
  const { state, userId } = payload;
  if (state === 'Active') {
    const element = await stream.attachShareView(userId);
    document.getElementById('share-container').appendChild(element);
  }
});
```

With a canvas, Mariam would call `await stream.startShareView(receiveCanvas, userId)` instead. Here `stream` comes from `client.getMediaStream()`.